**Message attributes on Claude OpenTelemetry spans**

The message attributes on spans from the Claude API and the Anthropic SDK are JSON strings that follow the message format of the OpenTelemetry GenAI (generative AI) conventions. The mapping is one to one: each Anthropic content block turns into one GenAI conventions message part. It holds on the Messages API and in Claude Managed Agents message events such as `agent.message`. A `text` block keeps its name and becomes a `text` part.